Three machines run a print shop's job-queue assistant with Docker Compose. After copying new certificate files, the operator sees a fresh reload message on two of them. On the third, she rebuilt the containers right after the copy and is still waiting for the same message.

She doesn't need it there. When you replace the certificate authority (CA) of a supplied server certificate on a Claude Enterprise MCP tunnel, a Docker Compose host counts as no longer serving the old certificate if it meets one of two conditions:

* You created its containers again after copying the new files.
* `docker compose logs --since 1h mcp-proxy` shows `TLS certificate reloaded` with a time after the copy.

Containers created before the copy don't satisfy the first condition. Every host must meet one condition before you continue, so with all three accounted for, she can test the tunnel with a tool call.